**Q: So I tagged Claude once in a Slack thread to ask a quick question, and now my teammate and I are going back and forth and it keeps chiming in on stuff we're saying to each other. How do I get it to pipe down?**

That behavior is expected from Claude Tag. Once `@Claude` is mentioned in a Slack thread, it follows the whole conversation there and may reply to messages that weren't addressed to it. To quiet it, reply in that thread with an instruction such as:

```
only respond when I @-mention you
```

Claude follows that instruction for the rest of the thread. Replies to untagged top-level messages in the channel are a separate matter, controlled by the channel's **How Claude participates** setting.